**Q: I can't find any Foundry class after importing `anthropic-java`. Am I stuck hand-writing HTTP calls to use Claude on Microsoft Foundry?**

No hand-written calls are needed. The class you are looking for is `FoundryBackend`, and it is missing because the Anthropic Java SDK ships it in a separate artifact, `com.anthropic:anthropic-java-foundry`. Install that artifact alongside `anthropic-java`, using one version for both:

```kotlin
implementation("com.anthropic:anthropic-java:3.27.0")
implementation("com.anthropic:anthropic-java-foundry:3.27.0")
```

There are two ways to create the backend, `FoundryBackend.fromEnv()` and `FoundryBackend.builder()`. Pass the result to the client builder:

```java
AnthropicClient client = AnthropicOkHttpClient.builder()
    .backend(FoundryBackend.fromEnv())
    .build();
```